**Hybrid cloud earns top marks for data infrastructure in Anthropic's AI readiness assessment, right?**

No, hybrid cloud is the middle level. For the data infrastructure dimension, the readiness matrix in Anthropic's Enterprise AI Transformation Guide gives 3-4 points ("Growing capability") to an organization with hybrid cloud and basic DevOps. Top marks of 5-6 ("Transformation ready") go to an organization that is cloud-native and has a strong engineering team. At the other end, legacy systems with limited cloud score 1-2 ("Building foundation"). The progression runs from legacy systems, to hybrid cloud, to cloud-native.